When Keycloak is told to require a claim that no grant carries, a test agent's tool call must leave an `answer` of `invalid_request` in the session's deployment log. That is one of the required results for a realm that accepts workload authorization grants from a self-hosted Claude Managed Agents deployment. An administrator triggers it by temporarily swapping the claim name `platform` for something like `platform_test`. The swap is made in the client profile's `jwt-claim-enforcer` executor, and the call must work again once it is reversed.